**Glossary: terms around the Claude SDK tool runner**

*Tool runner.* A beta helper in Anthropic's SDKs for tool use with Claude. It does four things without extra code from the developer: it executes tools when Claude calls them, carries the request/response cycle, maintains conversation state, and adds type safety and validation.

*Supported SDKs.* The runner ships in seven languages. Python, TypeScript and C# have it, and so do the Go, Java, PHP and Ruby SDKs.

*Tool helper.* The language-specific construct that turns code into something the runner can execute. Python uses the `@beta_tool` decorator, or `@beta_async_tool` when the async client is in use. TypeScript has two functions, `betaZodTool()` and `betaTool()`. C# has the `BetaRunnableTool` class.

*`BetaRunnableTool`.* The C# form of a tool. Its `Definition` holds the tool's JSON schema, and its `Run` delegate is the code that executes when Claude calls the tool.

*Runtime validation.* A check that the input Claude generated fits the tool. The runner provides validation in general, with one exception: TypeScript's `betaTool()` does not validate Claude's input at runtime, so any check that is needed goes inside the tool's `run` function.

*Tool result.* The value a tool hands back. The SDK's tool signature determines whether it is a string or content blocks. A plain string ends up as one text content block.

*Content block.* A typed piece of a result: text, image, or document. Returning blocks of these types is how a tool delivers a multimodal result instead of text alone.